A birdsong-identification app has a hand-written queue that slows its calls to the Claude API, and the developer chose the queue's speed by guessing. What she needs to know is what sets the real ceiling on requests.

On the Claude API, rate limits affect how many requests you can make, and they vary with your usage tier. There are three standard tiers:

- **Start** has entry-level limits for getting started.
- **Build** has increased limits for applications that are growing.
- **Scale** has the highest standard limits and is meant for production workloads.

She should tune the queue to the limits of the tier she is on today and revisit it when that tier changes. If the app one day needs more than Scale allows, no higher standard tier exists. Limits beyond Scale are arranged by contacting Anthropic's sales team at https://claude.com/contact-sales.